"Public projects" is a project-sharing setting in Claude Enterprise, where a project is a workspace with its own context and files. Turning it off reaches what already exists: every public project becomes private, and anyone who wasn't added to one loses access. Switching the setting back on doesn't reverse the change, since those projects stay private. Sharing with named people or groups continues while it is off (sharing a project with a group is in beta).